Herogen, Delivery Hero's autonomous software delivery agent, had what the Claude case study on the company calls a scrappy origin, reflecting Delivery Hero's approach to intrapreneurship. Rodrigue Schäfer, Vice President of Platform, said his group had a strong belief in the product and the technology. In his words: "We pulled in a principal engineer and two staff engineers and put them on this as a virtual team, self-funded within my organization."